Ramp's security team built the infrastructure that enforces what the company's agents can access, according to CTO Rahul Sengottuvelu. Answering Boris Cherny on Office Hours, he said the team is very closely tied to the effort: it helped set up the network access policies and helped get the keys. Its members are also regular users of the agents themselves.